Hold a late correction, such as "use metric units", until Claude's turn is done. If a server tool like web search has yet to run, content added behind your `tool_result` blocks ends the turn, and the Claude Messages API rejects the request with a 400 error. Deliver the correction later, as its own user message in the same `messages` list, after a response whose `stop_reason` is neither `tool_use` nor `pause_turn`.